**Offline agent, Claude Managed Agents: it has to write files and run commands, but no searching or fetching. Shortest tool config?**

Leave the toolset enabled and disable the two web tools by name. With the Python SDK, give `client.beta.agents.create` this argument:

```python
tools=[{"type": "agent_toolset_20260401",
        "default_config": {"enabled": True, "permission_policy": {"type": "auto"}},
        "configs": [{"name": n, "enabled": False} for n in ("web_fetch", "web_search")]}]
```

`default_config` keeps `agent_toolset_20260401` on, and `configs` turns off `web_fetch` and `web_search`. A test writer in a Managed Agents (beta) multiagent session is the typical case: it adds test files and runs the test command without using the web tools. A read-only reviewer uses the reverse pattern, with `"enabled": False` as the default and `read`, `glob` and `grep` enabled individually.